Claude in Chrome is a browser extension that Claude Code integrates with to gain browser automation capabilities. The integration is available from the Claude Code CLI and from the Claude Code VS Code extension. With Chrome connected, Claude can test web apps, debug with console logs, automate form filling, and extract data from web pages. Using it requires extension version 1.0.36 or later, a direct Anthropic plan (Pro, Max, Ultra, Team, or Enterprise), and a Claude Code sign-in through `/login`.